If all calls start failing roughly 30 minutes into a session in a Claude Code self-hosted environment (public beta, Team and Enterprise plans), suspect your wrapper script. It has probably cut the session's stdin, the channel the runner uses to deliver each rotated `CLAUDE_CODE_OAUTH_TOKEN`. With Claude Code v2.1.352 or later both on the runner and in the session, you can look for evidence in the runner's log: `WARNING:` lines that include `reports that its stdin has closed` or `NOT delivered`.